Five models can't advise Claude Sonnet 5.5: Sonnet 4.6, Claude Sonnet 5, and Claude Opus 4.6, 4.7 and 4.8. If Claude Sonnet 5.5 is the executor (the model running the Claude API request) and one of them is set as advisor, the call fails with a 400. When that error appears in such a setup, the field to change is `model` on the advisor tool.